**Won't my bearer token leak if teammates reuse an agent that talks to an MCP server?** *I assumed the token is saved inside the agent.*

It isn't stored there. In Claude Managed Agents (beta), creating an agent only declares each Model Context Protocol (MCP) server by name and URL, and you supply no authentication tokens at that stage. Credentials arrive at session creation, when you reference a vault, which is a collection of credentials that you register beforehand and point to by ID. In the Python SDK:

```python
session = client.beta.sessions.create(
    agent=agent.id,
    environment_id=environment.id,
    vault_ids=[vault.id],
)
```

Because of this split, the reusable agent definition carries no secrets, and every session can authenticate with credentials of its own.